**Briefing: the Ngrok Agent Skills plugin**

Ngrok Agent Skills is a plugin in the Claude marketplace, found at claude.com/marketplace/plugins/ngrok-agent-skills, where an "Add to Claude" link adds it to Claude. Its listing sums up the purpose in one line: "Expose local services, route and secure traffic, receive webhooks, and more."

Six skills come with the plugin:

- `expose-localhost`
- `ngrok-engine`
- `ngrok-setup`
- `ngrok-surfaces`
- `provision-sandbox-access`
- `receive-webhooks`

Two of these deal with groundwork: getting access to ngrok and understanding how it treats traffic.

*Getting access.* The `ngrok-setup` skill gets a user authenticated and ready to use ngrok. It is not tied to one way of working, and it covers whatever surface the task needs. A surface here means the place from which ngrok is used: the agent CLI (a command-line tool), an SDK, or infrastructure-as-code. The skill detects what is already installed and walks through the authtoken step, which is done one time.

*Understanding the model.* The `ngrok-engine` skill is described as a reference for ngrok's traffic model. It explains what an endpoint is and what happens to traffic at the edge. Among its topics are the three endpoint types, which are agent, cloud and internal, along with bindings and the protocols HTTP, TLS and TCP.

A person who cannot yet authenticate with ngrok has a problem for `ngrok-setup`. A person who wants to know how a cloud endpoint differs from an internal one has a question for `ngrok-engine`.